A Romanian carpenter who recently moved to Belgium needs to call his bank about a problem but is not comfortable explaining it in another language. Anthropic's customer story about bunq describes a feature built for this case. According to the story, in 2024 bunq became the first bank to launch real-time speech-to-speech AI translation. A user speaks to a support agent in their native language, and Finn, bunq's AI assistant, translates the conversation as it happens. The bunq app itself is also translated into 38 languages. The story says that together these two steps broke down barriers that had long kept millions of people out of modern banking services.